Last month a bicycle shop paid to promote several Instagram posts and also ran ads. Now the manager, Hana, is looking at the month's results and cannot tell how much of them the unpaid posts earned on their own.

What she wants to isolate is organic performance, meaning results that were not paid for. The Instagram Insights – Automations.app plugin in the Claude marketplace has a skill named instagram-organic-vs-paid for this. As its listing puts it, the skill separates organic Instagram performance from two kinds of paid activity: boosted posts and paid Meta Ads reporting. Both of the shop's forms of spending fall on the paid side of that line.

Hana can add the plugin, which is for professional accounts, through "Add to Claude" on its marketplace page. All nine of its skills are read-only and use authorized exports or data already available in her host.